A site reliability engineer notices that her trace dashboard has gone quiet for several workspaces and wants to know whether Anthropic is still sending anything to her collector. Her team manages the export with the Anthropic Terraform provider, which is in public beta.

The resource involved is `anthropic_beta_telemetry_destination`, which describes an OpenTelemetry destination: an OTLP/HTTP endpoint that receives the spans of the workspaces it covers. Its `state` attribute shows whether the destination receives deliveries, through two nested attributes, `enabled` and `disabled`. All of these are read-only, and Terraform does not change `state`.

If the API has disabled the destination, she enables it again in the Console or through the API. Running `terraform apply -replace` also produces an enabled destination, but it deletes the old one first, so export stops if the API refuses the new one.